**Checking what Claude Tag can reach from a Slack channel**

*How do I see what Claude has access to in a given channel? And who fixes it if something's missing?*

Ask Claude Tag directly by posting this message in the Slack channel you are curious about:

```text
@Claude what can you access from this channel?
```

That question is the way to check the channel's connections. When the channel lacks a connection you want, an admin can add it, so take the request to them. If your goal is only to catch up on conversations, a missing connection won't block you: Claude Tag's recaps of threads and channels need no connections and rely on Slack history alone.